**Q: After Step 4 of the clinical-trial-protocol skill finishes, I assume the whole protocol is in `waypoints/04_protocol_operations.md`, since 4 is the step number. Is that the file to open?**

No, that file holds only part of the protocol. In Step 4 of this skill from Anthropic's life-sciences repository, `waypoints/04_protocol_operations.md` is a new file containing Sections 8-11, the operational, assessment and statistical material. The combined document goes elsewhere: Step 4 concatenates all protocol sections into `waypoints/02_protocol_draft.md`. To read the protocol from beginning to end, open the draft file despite the `02` in its name. To review just what Step 4 added, such as adverse event reporting or the statistical analysis plan, open the `04` file.